**Q: My connector to the Managed Agents TypeScript MCP server shows "couldn't connect". That has to be a bad token, so I'll just regenerate it and be done?**

Not necessarily. For the HTTP mode of the anthropics/claude-quickstarts server (`managed-agents/mcp-server-typescript`), the quickstart groups HTTP 401 and the connector's "couldn't connect" message together and lists three causes: the URL is wrong, the server is not reachable, or the token doesn't match.

A new token addresses only the third cause. Confirm the URL, confirm that the server can be reached over the network, and then compare the bearer token the client sends with the one the server expects. The server answers a wrong token with a bare 401 and never logs the token.